After a rough week of breakdowns, a night-shift supervisor opens the morning report and wants to know whether its headline number can be believed. That number is OEE, availability times performance times quality, and the OEE reference in the Claude for Manufacturing daily-production-report skill explains why it gets such scrutiny. According to the reference, a plant reporting 60–70% is normal and 85% is world-class. Everyone in operations knows the figure by heart, so an error in it is easy to spot and costly. The reference says a wrong OEE destroys trust in the whole report, and gives the case of a supervisor who sees 91% on a bad week and stops reading.